Changing an existing organization service account uses POST on `/v1/organizations/service_accounts/{service_account_id}`, while reading it uses GET on that same path. Without the ID segment, `/v1/organizations/service_accounts` accepts a POST to make a new service account and a GET to list them. The Anthropic Rust SDK exposes these four requests through the beta resource `client.beta().organization().service_accounts()`, with the params types and awaited return types below.

```text
create(ServiceAccountCreateParams)      -> BetaServiceAccount
retrieve(ServiceAccountRetrieveParams)  -> BetaServiceAccount
update(ServiceAccountUpdateParams)      -> BetaServiceAccount
list(ServiceAccountListParams)          -> Page<BetaServiceAccount>
```